**What a delegation call contains**

Handing work to a subagent in the Claude Agent SDK means stating what the task is, what the subagent is asked to do, and which subagent should do it. For a hiring analysis in the Python chief of staff agent from the Claude Cookbook, the label "Analyze hiring impact" travels as `description`, the request travels as `prompt`, and `financial-analyst` travels as `subagent_type`. The main agent makes this call itself, and the tool receiving the three parameters is the Agent tool.

```json
{"description": "Analyze hiring impact", "prompt": "Analyze the financial impact of hiring 5 engineers...", "subagent_type": "financial-analyst"}
```